**Two teams, one internal service**

Finance already uses Claude in Slack to query an internal billing API. Now support wants the same access, and the admin, Leo, sees a note in the dialog saying the service is already in a bundle. He assumes something went wrong.

Nothing did. In Claude Tag, a gateway (the token-checking service a company runs in front of its systems) can belong to more than one access bundle, and it applies wherever those bundles apply. The note isn't an error. The **Access bundle** list simply offers only the bundles the gateway isn't in yet.

Leo has two routes. He can add the gateway to support's bundle from that list. Or, to use it in more channels without another bundle, he can apply a bundle it's already in, such as finance's, to the places where support needs it.